**Q: Total beginner here. I've never sent a request to Claude through Vertex AI, and I don't know where to start. Is there a lesson on the basics?**

Start with "Accessing Claude with the API", the first module of the Claude Academy course "Claude with Google Cloud's Vertex AI". It opens with three lessons on getting going: "Accessing the API", "Vertex AI Setup" and "Making a request". From there it moves to multi-turn conversations, system prompts, temperature and response streaming. The last two lessons are "Controlling model output" and "Structured data". A quiz on accessing Claude with the API closes the module, and the Prompt evaluation module comes next.